A backstop, for self-hosted workers in Claude Managed Agents (beta), is the fallback limit that ends a hung call to a wrapped MCP server, meaning an MCP server whose tools the worker calls through an MCP client. It matters when that client has no timeout of its own. In that case the hung call turns into an error tool result only once the backstop fires. Which limit acts as the backstop depends on the SDK language of the worker.